Files in a sibling git worktree need some setup before a Claude Code skill with `paths` patterns will activate for them. You have three routes. Launch Claude Code from within the worktree. Or add the worktree using `/add-dir` and then tell Claude to `cd` there, since that second step is also needed. Or relocate the session you already have running into the worktree, which is what the `/cd` command does.